**The "Stop running work" step and a refused migration**

"Stop running work" is the upgrade step to return to when the log of self-hosted Claude Managed Agents says `servers of another release are still running`. That message marks a refused migration, and the refusal leaves your database unchanged. Repeat the upgrade from that step and confirm that every server stops. A server that didn't shut down cleanly counts as running for 20 seconds, so wait that long first.